**Q: Quick one before I create a Claude Platform workspace: is the "workspace geo" choice something I can revisit later, and what are my options?**

**A:** It can't be revisited. Workspace geo is set at the moment the workspace is created and can't be changed afterward. The list of options is short, too: `"us"` is currently the only workspace geo available.

Workspace geo controls where data is stored at rest and where endpoint processing, such as image transcoding and code execution, occurs. Don't confuse it with inference geo, the other data residency setting. Inference geo decides where model inference runs, works per request through the `inference_geo` parameter or a workspace default, and is independent of workspace geo.